A seller has approved an angle for her outreach, but her team runs several sequences and she isn't sure which one suits this contact.

The compose-outreach skill in the Common Room plugin has Claude list the enrollment destinations with commonroom_list_action_destinations, using the action enroll_in_sequence. Claude recommends the destination whose name or steps fit the hook, meaning the chosen reason for reaching out, and says why.

Claude also settles who the message comes from. It asks for the sending mailbox when the provider needs one, and Zoom Engage sends as the seller by default.

The step can end early. If the Sequences category is disabled, Claude stops and says that a workspace admin can allow it. In that case the seller needs her admin before any enrollment can go ahead.